"Running auto mode in production" is an Anthropic article about Claude Code, written by Molly Vorwerck and dated August 7, 2026. It describes how and why teams at three companies, Nuro, Gusto and Garner Health, use auto mode as their daily driver to balance speed with safety in their production environments. Auto mode is the Claude Code setting in which a classifier evaluates each action an agent wants to take and blocks the ones that look potentially harmful, instead of asking the user to approve every command.